Easier server deployment at the price of more client code: that was the tradeoff behind letting MCP clients find OAuth 2.0 protected resource metadata at a well-known URL. Servers in distributed environments no longer had to inject the WWW-Authenticate header, but clients needed probing logic for 401 responses arriving without it. The Model Context Protocol proposal that weighed these pros and cons was SEP-985, created 2025-07-16. It is now Final, so the current specification and changelog, rather than the proposal, state today's requirements.